# Lab exercise: watch thinking text appear and disappear (Go SDK, Claude Opus 5.6)

**Goal.** See how the `Display` option of adaptive thinking, the mode in which Claude chooses how much to reason, changes a response from the Anthropic Go SDK.

**Step 1: build the request.** The SDK has no `ThinkingConfigParamOfAdaptive` helper. Declare a `ThinkingConfigAdaptiveParam` variable, then place its address in the `OfAdaptive` field of a `ThinkingConfigParamUnion` literal. Both types come from `anthropic-sdk-go/message.go`.

```go
client := anthropic.NewClient()
adaptive := anthropic.ThinkingConfigAdaptiveParam{Display: anthropic.ThinkingConfigAdaptiveDisplaySummarized}
params := anthropic.MessageNewParams{
    Model:     "claude-opus-5-6",
    MaxTokens: 16000,
    Thinking:  anthropic.ThinkingConfigParamUnion{OfAdaptive: &adaptive},
    Messages: []anthropic.MessageParam{
        anthropic.NewUserMessage(anthropic.NewTextBlock("Is 391 a prime number?")),
    },
}
resp, err := client.Messages.New(context.Background(), params)
if err != nil {
    log.Fatal(err)
}
```

**Step 2: label each block.** `resp.Content` mixes block types, and a type switch on `block.AsAny()` sorts them.

```go
for i, block := range resp.Content {
    switch b := block.AsAny().(type) {
    case anthropic.ThinkingBlock:
        fmt.Println(i, "reasoning:", b.Thinking)
    case anthropic.TextBlock:
        fmt.Println(i, "answer:", b.Text)
    }
}
```

Check the printed indexes. Thinking blocks, of which there can be more than one, sit before the final text block.

**Step 3: remove `Display`.** Change the declaration to `anthropic.ThinkingConfigAdaptiveParam{}` and run the program again. The reasoning lines now print nothing after the label.

**Explanation.** Display defaults to omitted on Opus 4.7+, which covers Claude Opus 5.6, and also on Sonnet 5+, Fable 5/5.1/5.2 and Mythos 5/5.1/5.2. Thinking stays on for Claude Opus 5.6 in both runs; only the visibility of the text differs, and `ThinkingConfigAdaptiveDisplaySummarized` is the value that requests it.